**Q: Our agents run long builds that chew through CPU and memory. I assume that with a self-hosted sandbox for Claude Managed Agents we'd get to pick the machine size ourselves. Is that so?**

It is. In a self-hosted sandbox, where a Claude Managed Agent executes tools on infrastructure you control or with a managed sandbox provider, the compute is under your control. Two things are set on your side: resource sizing and the runtime image. Anthropic's announcement of May 19, 2026, which introduced the feature in public beta, named long builds and image generation as examples of compute-heavy work, and said agents doing such work get the CPU, memory and capacity the task needs.